**Q: Our team handles both sales and purchasing contracts. When would we use the `--side` option of the commercial-legal setup interview?**

The cold-start-interview skill in Anthropic's claude-for-legal repository names two situations. One is that you picked "both" at initial setup and now want to build the second side of the playbook. The other is that you want to rebuild one side without disturbing the other. For example, a team that wants to redo its purchasing playbook and leave its sales playbook as it is would run:

```
/commercial-legal:cold-start-interview --side purchasing
```